Is the product under test on the market and used as its approved labeling directs, and, if it is a device, has it been altered for the trial? A protocol is expected to answer both: commercial availability with on-label use, and any device modifications made for the study. The instruction appears under Study Intervention Description, Section 6.1.1, in the FDA Clinical Protocol Template of Anthropic's anthropics/healthcare clinical-trial-protocol skill.